A client reading a Claude Managed Agents session may see a tool call, then events from unrelated agent work, and only later the result of that call. The event types for the call are the familiar ones, and the scripts through which the agent made the call never appear in an event, nor does their output. This interleaved ordering is expected in sessions that have the async tools beta enabled.